**When is it time to escalate a stuck ZDR status?**

*Impatient asker:* An end customer's `data_retention_exemption.status` isn't `active`. Can I go straight to my Anthropic account team?

*Answer:* Escalation is the last step for a zero data retention (ZDR) status on a Claude API user profile. First ask the customer whether their application is in review, declined, or still approved, and whether they linked the profile to the organization Anthropic approved. Next confirm your prerequisites, that you accepted the Platform Zero Data Retention terms, and that `access_type` is `application`. If the customer is approved and the status still isn't `active` after all that, ask your account team to have Anthropic check the user profile. Keep the requests in the workspace with 30-day retention while you wait.